**Decision guide: does a research question fit the Fiscal.ai plugin?**

Three checks help decide whether a question falls within what the Fiscal.ai plugin for Claude is listed as covering.

**1. Is the question about a public company?** The Claude marketplace presents Fiscal.ai as a provider of financial data and research on public companies. That is the scope its listing states.

**2. Does the topic match an area named for `fiscal`?** The plugin includes a component named `fiscal`, and the listing's description of it names several kinds of material. Someone still looking for companies to study is doing company discovery, which is named. A question about what a company has filed falls under filings, and one about its reported accounts falls under financial statements. Segments and KPIs (key performance indicators) appear together as one item. Prices, capitalization and ratios are named as well. A topic missing from these items is not necessarily excluded, because the displayed description breaks off before its end.

**3. Does it matter where the material comes from?** The listing describes the data and research as "source-linked" and says that they arrive through the production Fiscal.ai MCP (Model Context Protocol), which is what `fiscal` uses.

When a question passes these checks, the plugin's page is at claude.com/marketplace/plugins/fiscal-ai, where an "Add to Claude" link is offered.